Ravi maintains a checkout service and wants a model to look over each of Claude's edits for price changes. His instructions to the model have two needs: they must include the details of the edit that just happened, and they must mention a literal dollar amount.

Claude Code's prompt hooks and agent hooks, which send text to a model when a lifecycle event fires, handle both in their `prompt` field. Writing `$ARGUMENTS` there marks the spot where the hook input JSON goes, that is, the JSON context Claude Code supplies about the event. For literal text, a backslash is the escape: `\$1.00` renders as `$1.00`. Ravi's prompt text reads:

```text
Flag any price set below \$1.00 in this edit: $ARGUMENTS
```

The model receives the amount as `$1.00`, followed by the event's JSON.